**Reading the consent request**

Greta, a Microsoft Entra Global Administrator at an architecture practice, is reviewing what Claude asks for before she consents for the tenant. Her colleagues only want to search mail and files, so she is surprised to see write access requested.

The Microsoft 365 connector has five basic permissions for work or school accounts:

| Permission | Purpose |
|---|---|
| `User.Read` | Sign in and read user profile (basic requirement) |
| `openid` | Sign in with organizational account |
| `offline_access` | Maintain access to data |
| `email` | View email address |
| `profile` | View basic profile information |

Further permissions cover mail, calendar, the user directory, chats, channels, meetings, files, and sites. The write permissions are requested as part of the updated consent set, but they are used only when write tools are enabled, and that requires an admin. Greta can also revoke specific permissions in Microsoft Entra Admin Center.